Administrators of a Claude Enterprise organization can tell every blocked user where to request an exception by configuring a standing message. It appears after the per-request reason, which the organization's AI security server provides in the verdict's `deny_reason` field. If they skip this configuration, users get a built-in default that points them to their administrators. The two parts together form the blocked-by-policy message that Inference hooks display when a `deny` verdict rejects a request, and the Activity Feed logs each such denial.